An options trader wants to see at a glance how a stock moved after each recent results announcement over the past year.

The S&P Global earnings-preview-beta report template (anthropics/financial-services) covers this with `createAnnotatedPriceChart(canvasId, labels, prices, earningsDates, ticker)`. It plots daily closing prices as a line and draws a dashed vertical line at each earnings date. Each date is an object with `date`, `label` and `move`:

```js
[
  { date: '2025-05-15', label: 'Q1 FY26', move: '+3.2%' },
  { date: '2025-08-15', label: 'Q2 FY26', move: '-1.8%' }
]
```

Color depends on the text of `move`: a string starting with '-' gets red (#c0392b), and anything else gets green (#0d7a3e). `move` must be a string, because the helper calls `startsWith` on it. Label positions alternate between `'start'` and `'end'`, and each label reads like "Q1 FY26 (+3.2%)".